**Briefing: the Fingerprint plugin in the Claude marketplace**

Fingerprint is a plugin with its own listing in the Claude plugin marketplace on claude.com, at https://claude.com/marketplace/plugins/fingerprint. The listing gives the plugin's name as Fingerprint and describes it in three words: "Fingerprint Device Intelligence".

The marketplace shows a field called the developer tier on the listing, and for Fingerprint that field reads Verified. The term has a stated meaning, which appears beside the label: "Verified plugins come from developers whose identity Anthropic has verified." Applied to this case, Anthropic has verified the identity of the developer behind Fingerprint. The party that does the verifying is Anthropic, and the thing that is verified is who the developer is.

Key points for reference:

- **Name:** Fingerprint
- **Type:** a plugin for Claude, listed in the plugin marketplace on claude.com
- **Description:** "Fingerprint Device Intelligence"
- **Developer tier:** Verified
- **Meaning of the tier:** the plugin comes from a developer whose identity Anthropic has verified

The listing also carries an "Add to Claude" link, which opens in a new tab, and a "Learn more" prompt that follows the explanation of the developer tier.